PR Steward treats review bots' findings on a GitHub pull request according to which bot left them. For Code Review, another of the Claude Ship agents, it works on the findings marked **Important**. For other bots, it works on lint findings and bugs. PR Steward is the agent that pushes fixes to a team's pull requests, and it is in public beta on Claude's Team and Enterprise plans.